Badger Maps (Standard) for Claude, the marketplace listing of the Badger Maps field sales platform, includes ten account tools among its 21 tools:

```
create_account
delete_account
get_account
get_account_brief
get_account_by_external_id
get_accounts_in_area
list_accounts
search_accounts
update_account
update_account_address
```

Going by their names, the tools cover creating, deleting, getting, listing, searching and updating accounts. Accounts are the largest tool group in the listing, ahead of routes, check-ins, follow-ups and users.